Ten rounds of tool results, each followed by the same reminder, leave ten copies in `messages`, yet nine of them can cost no input tokens. Claude Fable 5.1 sees only the last copy, because the Claude API has cleared the ones that a later user message now follows. The cleared entries remain in the array, unseen. This holds when each reminder is a `role: "system"` entry with `clear_at: "next_user_message"` and the request sends the beta header `mid-conversation-system-clear-at-2026-08-21`, which makes the entry a turn-scoped system message.